`/claude-api latency-optimize`, a Claude API skill command run in Claude Code, does two jobs. First, it measures where an application waits for the Claude API. Second, it tests changes that make the wait shorter without lowering the quality of the output.

```
/claude-api latency-optimize
```

The word "latency" in the command name refers to the time a model spends processing a prompt and generating a response.